**Someone mentioned that Rick Rubin did a project with Claude. The music producer? What was it?**

Yes, the music producer. His project is called "The Way of Code," and it paired 81 meditations with interactive artifacts that anyone can reshape with Claude. Artifacts are the apps, tools and games that Claude creates from an idea described in conversation. Anthropic featured the project in its June 25, 2025 artifacts announcement under the heading "When conversation becomes creation," and described it as exploring how conversation itself becomes a form of creative expression.